`anthropic.Base64PDFSourceParam`, `anthropic.URLPDFSourceParam` and `anthropic.PlainTextSourceParam` each tell the Claude API where a document's content comes from. In the Anthropic Go SDK, the first carries in-memory PDF bytes encoded as base64, the second gives the web address of a PDF, and the third holds plain text. One generic helper, `anthropic.NewDocumentBlock`, turns any of them into a document block.

```go
fromMemory := anthropic.NewDocumentBlock(anthropic.Base64PDFSourceParam{Data: b64})
fromWeb := anthropic.NewDocumentBlock(anthropic.URLPDFSourceParam{URL: "https://..."})
fromText := anthropic.NewDocumentBlock(anthropic.PlainTextSourceParam{Data: "..."})
```